`ant apply` is a command of the Anthropic CLI (`ant`), the command-line tool for Claude Platform. It supports keeping platform resources as files under version control, and it is the recommended method for doing so. Six kinds of resource are covered by that recommendation: agents, environments, skills, memory stores, vaults and deployments.

```
ant apply
```